A developer working in Go, Ruby or PHP does not need to write retry logic, streaming support or error handling for the Claude API from nothing. The same is true in Python, TypeScript, C# and Java, and in Rust, where the library is still in beta. All three features ship inside the language packages that Anthropic publishes for Claude Platform, known as the client SDKs.